**We're a parent org and exported Access Transparency events for all our child orgs into one file. `axt-verify events` fails most rows. What's wrong?**

The combined export is the cause. Each organization has its own transparency log (beta), and `axt-verify` checks against the one named by `--org`. Any event whose `organization_uuid` differs from the `--org` value fails with exit status `1`, so in a mixed file only one child's events can pass.

Divide the export by organization before verifying, then invoke `axt-verify events FILE` once per part, passing that child's UUID with `--org`. Take each child UUID from the Claude Console, for example from the parent's list of organizations, and not from the Compliance API responses you are checking.